# Pairing session: "Where does the Claude API keep the chat?"

Two developers are working on a TypeScript chat feature that uses `@anthropic-ai/sdk`.

**Ravi:** I sent the user's name in one call and "What's my name?" in the next. How do I link the two calls?

**Noor:** Through the `messages` array. The Claude API is stateless: it holds nothing from the previous request. Every call has to carry all the earlier `user` and `assistant` turns. A message thread is the exception, and we aren't using one.

**Ravi:** So the second request contains the first exchange as well?

**Noor:** Yes, like this:

```typescript
import Anthropic from "@anthropic-ai/sdk";

const client = new Anthropic();

const messages: Anthropic.MessageParam[] = [
  { role: "user", content: "My name is Alice." },
  { role: "assistant", content: "Hello Alice! Nice to meet you." },
  { role: "user", content: "What's my name?" },
];

const response = await client.messages.create({
  model: "claude-opus-5-6",
  max_tokens: 16000,
  messages: messages,
});
```

**Ravi:** I was about to write my own `Turn` interface for those entries.

**Noor:** Skip it. `Anthropic.MessageParam` already describes them, and `Anthropic.Message` and `Anthropic.Tool` come with the SDK too. Use the SDK types for all API data and don't redefine them.

**Ravi:** Our users often hit Enter twice and send two messages before a reply arrives. Do I merge those by hand?

**Noor:** There's no need. Two `user` entries in a row are allowed, and the API combines consecutive messages of the same role into a single turn.

**Ravi:** Then can the array open with our bot's welcome line as an `assistant` entry?

**Noor:** No. The first message must have the role `user`.